**Seeing what Zoom sends and whether a token is issued**

To see what reaches a Zoom Team Chat app, log `req.body.event`, `req.body.payload` and `req.headers` inside the `app.post('/webhook', ...)` handler. To find out whether token generation works, run a script that calls `getChatbotToken()` and prints just 20 leading characters of the result. The Zoom plugin's Team Chat troubleshooting guide in anthropics/knowledge-work-plugins suggests both and names the script `test-token.js`:

```javascript
// Test script: test-token.js
require('dotenv').config();
const { getChatbotToken } = require('./utils/auth');

(async () => {
  try {
    const token = await getChatbotToken();
    console.log('✅ Token generated successfully');
    console.log('Token:', token.substring(0, 20) + '...');
  } catch (error) {
    console.error('❌ Token error:', error.message);
  }
})();
```